Knowing the cloud vendor isn't enough to tell whether an agent in Claude's Managed Agents can receive search results (`search_result` blocks of your own text), because the specific offering decides. Amazon Bedrock and Amazon Bedrock (bedrock-runtime) have no such listing, while Claude Platform on AWS does. The Google managed version of Claude Models on Google Cloud lacks it, and the Anthropic managed version has it. Microsoft Foundry has no listing for the combination.